The survey results, the final draft and the rubric for a sociology group project are all stored in Google Drive. The member in charge of slides keeps downloading them to her laptop just to attach them to a chat with Claude.

Enabling the Google Drive integration in Claude.ai ends the download-and-attach routine, because Claude can then pull relevant files without manual uploads. She connects Google Drive, describes the talk that the group has to give, and asks Claude to extract key findings and build a slide outline and speaker notes from the group's paper and survey data. Manual upload remains available for anything stored elsewhere: she can click the (+) button in the chat bar or drag and drop a file into the chat box area.